A bookkeeping startup releases an agent whose screens show only the startup's own name and never say which model is underneath. Nothing is missing from a branding standpoint, even though the agent is built on Claude Managed Agents, the beta feature from Anthropic. If the startup later adds a settings page that mentions Claude, that reference has to follow the rules on allowed and disallowed wording. The branding guidelines describe this arrangement directly: Claude branding is optional for partners, and the rules govern references to Claude when a partner makes them.